A user of Claude Desktop on 3P, version 20.24353.0 or later, may keep working after the app requests a restart for a configuration change. During that time Claude already loses access to a managed MCP server that the administrator removed. This doesn't hold if the server replaces web search or Web Fetch, or if the administrator removed the last server while also changing another setting. Claude also can't use any managed server's tool that the administrator has set to `blocked`.